A build notification in Zoom chat might combine a title, a line of text, some labelled values and a button. The `build-zoom-team-chat-app` skill of the partner-built Zoom plugin expresses each body element as an object with a `type`: plain text carries `text`, key-value pairs carry `items` with `key` and `value`, and buttons carry `items` with `text`, `value` and `style`. The title sits in `head`, with a nested `sub_head`. Both `head` and `body` belong to the Chatbot API message's `content` object.

```javascript
content: {
  head: { text: 'Build Notification', sub_head: { text: 'CI/CD Pipeline' } },
  body: [
    { type: 'message', text: 'Deployment successful!' },
    { type: 'fields', items: [{ key: 'Branch', value: 'main' }] },
    { type: 'actions', items: [{ text: 'View Logs', value: 'view_logs', style: 'Primary' }] }
  ]
}
```